**Q: The token counts in `message.usage` look too low for my Python Agent SDK agent, which spawns several subagents. Bug?**

It's a matter of scope. The `usage` dict on `ResultMessage` in `claude-agent-sdk` covers the main agent loop only. It leaves out subagents and other nested or auxiliary model calls, so a run that delegates heavily will look cheap there. In streaming input mode, its values are also per-turn.

When present, its keys are `input_tokens`, `output_tokens`, `cache_creation_input_tokens` (tokens used to create new cache entries) and `cache_read_input_tokens` (tokens read from existing cache entries).

For token and cost accounting, prefer the `model_usage` field on the same message. It breaks usage down per model and includes subagent calls.